Seeing every rule that has been defined, turning existing rules on or off interactively, and getting help are the three tasks covered by the helper commands in Anthropic's hookify plugin, a tool for creating custom hooks from markdown rule files. For the full list of rules, the command is `/hookify:list`. Enabling and disabling through an interactive interface is done with `/hookify:configure`, and help comes from `/hookify:help`.